Small talk wastes space, reasoned the author of an aquarium-care app on `claude-sonnet-5-6`. When older messages about water chemistry are summarized, his code drops the "thanks!" exchange that comes next and trims whitespace from the remaining recent messages before sending them on.

Both edits break the thinking he meant to keep. Compaction on the Claude API (beta, header `compact-2026-09-04`) returns a compaction block, and the turns after it are kept turns. For their thinking blocks to stay valid on a model with preserved thinking:

- Each kept message is sent exactly as it is in the history.
- The kept turns directly follow the summarized messages, with nothing skipped or added between the last summarized message and the first kept one.
- Summarized messages are not sent again.

The fix is to remove the cleanup step, so that the "thanks!" exchange and the original whitespace go out untouched.